Getting a file out of a Claude Managed Agents session and onto local disk takes two steps in Ruby once the session's files have been listed. First retrieve the content by file ID, then write what `content.read` returns with `File.binwrite`. The ID comes from an entry in the listing's `data`, obtained under the `managed-agents-2026-04-01` beta. The retrieval step in the Ruby SDK is `client.beta.files.download`.

```ruby
files = client.beta.files.list(scope_id: session.id, betas: ["managed-agents-2026-04-01"])
file_id = files.data[0].id
content = client.beta.files.download(file_id)
File.binwrite("output.txt", content.read)
```